To keep a Claude Code session going between prompts, first decide what should trigger the next turn. If the trigger is an elapsed time interval, choose `/loop`, which runs until you stop it or it ends on its own. When each finished turn should lead to the next and your own script or prompt should call the halt, a Stop hook fits. For finished turns that lead onward toward a completion condition checked by a model, use `/goal`; in interactive sessions it also starts a turn when an idle check-in or automatic retry comes due.